Claude Opus 5.5 would cost several times as much without prompt caching, the Claude Platform feature that caches repeated context. Anthropic re-priced recorded token counts from 478 SWE-bench Pro coding problems, charging every input token at the input price and leaving output tokens unchanged. Dividing by the cost as a customer is metered gave a factor of 2.4 at `low` effort, 3.3 at `medium`, 3.8 at `high`, and 5.4 at `xhigh` (one run). The factor rose with effort, the setting that trades cost for intelligence.